**Five required columns despite varying ERP headers**

Column names differ from one ERP to another while their meaning stays the same, so Claude for Manufacturing's data-consolidate skill identifies files by header signature, ignoring case and folding punctuation the way rung 3 of its normalization ladder folds a key. One signature has five required items: part number, operation sequence (for instance `op_seq`, `operation` or `oper no`), work center or resource, setup time, and run time per unit. Common extras are revision, operation description, a time unit column, an as-of or effective date, and an outside-processing flag. A file with that signature is a routing; operation actuals files are recognized by the same method.